A runbook is due at a dairy cooperative, where a developer must describe how to compare Claude's whole Slack setup with house policy. She has a pile of calls and no sequence.

An audit with the Claude Tag API (beta, Claude Enterprise organizations only) runs in this order, reading every page of each paginated list:

1. Call List Slack Workspaces with `include_inherited` set to `true`.
2. Call List Slack Channels the same way per workspace, sending `slack.workspace_id`, not the `slws_` ID.
3. With a connected Slack Enterprise Grid, list channels stored under the Grid's ID.
4. Call List Bundles (named sets of access) and list each one's targets, meaning its attachments.
5. Match `slch_` targets to channels, and `slws_` targets to workspaces and their channels.
6. Check claude.ai for access and channels that the lists omit.
7. Flag whatever policy forbids.